**`GET /rest/api/user/current` (Confluence Cloud REST API, v1)**

`GET /rest/api/user/current` is a v1 endpoint of the Confluence Cloud REST API that returns the authenticated user, meaning the account whose credentials were sent with the request. The confluence-api skill's endpoint reference, in Anthropic's claude-tag-plugins repository on GitHub, lists it as a sanity check. It belongs to v1 because, according to that reference, the v2 API has no user endpoints yet, so all user and group lookups go through paths under `/rest/api/`.

```
GET /rest/api/user/current
```